**Q: Do I need to copy each pod name into `kubectl logs` to verify a Helm install of a Claude Enterprise MCP tunnel behind a forward proxy? That's how I've been doing it.**

A: No. The label selector `-l app.kubernetes.io/component=gateway` picks the tunnel's pods, and both verification commands use it. The first shows readiness, and the second searches the `tunnel-client` container's logs for the state of the connection:

```bash
kubectl -n mcp-tunnel get pods -l app.kubernetes.io/component=gateway
kubectl -n mcp-tunnel logs -l app.kubernetes.io/component=gateway -c tunnel-client --prefix --tail=-1 |
  grep -E "relay authenticated|at capacity"
```

If your install has another install name, put it in place of `mcp-tunnel`. Expect `2/2` under `READY` for each pod, your route names in the `relay authenticated` lines, and no `at capacity` line.